Each pass through a traditional tool calling loop sends Claude the tool definitions and the accumulated conversation again. In its November 24, 2025 tutorial on programmatic tool calling, the Claude Cookbook keeps the rest of that Python request fixed: the model is `claude-sonnet-4-6`, `max_tokens` is 4000, and the beta `advanced-tool-use-2025-11-20` is switched on. These values go to the beta Messages method of the Anthropic Python SDK, `client.beta.messages.create`.

```python
client = anthropic.Anthropic()
MODEL = "claude-sonnet-4-6"

client.beta.messages.create(model=MODEL, max_tokens=4000, tools=tools, messages=messages, betas=["advanced-tool-use-2025-11-20"])
```